**Q: So Claude can never see password or card fields in the Claude Desktop 3P built-in browser, correct?**

"Never" overstates it. Claude Desktop on third-party (3P) keeps the password, one-time code, card, and Social Security number fields that it recognizes out of Claude's screenshots and page reads. This requires version 6.28899.2 or later in tasks, and 18.35363.0 or later in Code sessions.

The protection has limits. It applies only to fields that the app recognizes. A script that Claude runs on a page can still read such a field. And in a Code session, Claude still sees these fields on a `localhost` page and in a local file.